The clinical-trial-protocol skill in Anthropic's anthropics/healthcare repository ends with a completion summary that states the limits of the generated protocol. According to the summary, the protocol does not constitute regulatory approval or authorization, medical or clinical advice, a final study protocol, or a guarantee of regulatory success. It adds that professional consultation with regulatory affairs specialists, clinical trial experts and biostatisticians is "STRONGLY RECOMMENDED" before proceeding with clinical study planning.